**Q: Can I just reuse the "Reference: Custom Tool Loop" sample from the Python or TypeScript README for a Claude Managed Agents session that has async tools enabled?**

The loop does work with async tools, the session setting that lets the agent continue while calls run. Its gap is that it keeps no record of the calls it has started or of their results. That matters because several idle events can list the same call, even one already underway.

Unless your tools are safe to repeat, add the record yourself: save each call's event ID before starting it and its result before sending it, in storage that outlives your client. If running a tool twice does no harm, you can skip this addition.